**Referring to an MCP tool from options and from a subagent**

Suppose a Claude Agent SDK app in Python has an MCP server object, `policy_server`, that provides a tool named `check_policy`, and registers it with `mcp_servers={"expense": policy_server}`. To allow the tool on the main agent through `allowed_tools` in `ClaudeAgentOptions`, or to give it to a subagent through `tools` in `AgentDefinition`, write the full reference that includes the server key rather than the bare tool name. For this server and tool, that reference is `mcp__expense__check_policy`.

```python
AgentDefinition(
    description="Approves expenses under policy limits.",
    prompt="You approve expense submissions that are within policy.",
    tools=["mcp__expense__check_policy"],
)
```